**Q: My Claude API key isn't tied to a single workspace. How do I say which workspace my Go client means?**

Name the workspace in a request header called `anthropic-workspace-id`. In the Anthropic Go SDK you set it when building the client, using `option.WithHeader`:

```go
client := anthropic.NewClient(option.WithHeader("anthropic-workspace-id", "wrkspc_..."))
```

The first argument is the header name and the second is the workspace id, so replace the placeholder `wrkspc_...` with the id of the workspace you want. `WithHeader` belongs to the `option` package, imported as `"github.com/anthropics/anthropic-sdk-go/v2/option"`. This setup is for the case where the API key is not scoped to one workspace.